A tool-using Claude API request keeps its advisor tool, MCP connector and server tools when a second model answers after a refusal. One silent loss occurs: from the takeover onward, images from MCP tools are omitted. When you name backup models yourself, confirm that all of them handle forced tool use and async tools if the request relies on those. With `"default"`, where the refusal's category picks the model, candidates lacking async tools are passed over. These rules apply to the `fallbacks` field of server-side fallback (beta).